`tool_choice` `auto` and `output_config.format` are the two substitutes for forced tool use on Claude models that reject it, including Claude Sonnet 5.5 and Claude Fable 5.2. They serve different purposes in the Claude API. `{"type": "auto"}`, combined with a prompt instruction naming the tool, fits cases where the tool should really be called. It does not guarantee the call, so the application checks and retries. `output_config.format` configures structured outputs and fits cases where the forced `any` or `tool` call was merely a device for extracting JSON.